Diego, a technical writer, runs the Claude Code CLI in VS Code's integrated terminal while drafts sit open in the editor. He asks a general question about a build script and notices a line in the transcript saying that some lines from an unrelated draft were selected. He has started closing files before every prompt.

That line has the form `⧉ Selected N lines from <file>`, and it appears when a selection is included. While the CLI is connected to VS Code, it sends the editor selection and the active file's path with each prompt.

To limit what gets sent for all files, Diego turns off two settings of the Claude Code VS Code extension: **Attach Selection** and **Attach Open File**. Both need to be off. He finds the extension's settings by pressing `Cmd+,` (Mac) or `Ctrl+,` (Windows/Linux) and searching for "Claude Code".